Porting a Python or TypeScript loop that tags tool results with `cache_control` for prompt caching runs into a limit in C#. Those two SDKs let code edit a result before it is appended, but C# currently does not, since the `tool_result` block is assembled out of your reach and no hook changes it. The component with this restriction is the C# SDK tool runner for the Claude API, the beta helper that runs tools when Claude calls them.